**Fields removed from beta user profiles in the Anthropic C# SDK**

`trust_grants` (along with its type), `external_id` and `external_user_onboarded_at` were removed from the beta user profiles resource in version 13.18.0 of the Anthropic C# SDK, released 2026-12-07. Each has a replacement:

| Removed | Use instead |
|---|---|
| `trust_grants` | `programs` |
| `external_id` | `external_user_details.reference_id` |
| `external_user_onboarded_at` | `external_user_details.onboarded_at` |